**Fresh install, provider settings untouched. Where do the model calls go, and what's in them?**

A self-hosted Claude Managed Agents server sends its model calls to the Claude API unless you configure a different inference provider. Each call contains the conversation so far, with the tool inputs and tool results in it. A call to the Claude API also carries three identifiers:

- the ID of the session that the call belongs to
- the ID of that session's agent
- the ID of that session's environment

The Claude API is the default and not the only choice. Model calls can instead go to Amazon Bedrock, Claude Models on Google Cloud (Google managed), Microsoft Foundry, or your own model gateway.